An engineering consultancy on Claude Enterprise wants one spending figure per client. Its staff organize long engagements in claude.ai projects, but they also ask quick questions in standalone chats and write scripts in Claude Code. A developer building the firm's billing dashboard has been asking colleagues to note that loose work in a spreadsheet.

Chat and session tags replace the spreadsheet. They are labels for work done outside claude.ai projects: in chats, in Claude Code sessions and in Cowork sessions. A tag pairs a key, such as `cost_code`, with a value, such as `CC-4410`. A Usage and Cost Analytics API report can then count that tagged work along with project usage, so each client's cost code covers projects, chats and sessions together. The dashboard requests this by grouping on `tags.claude_apps[cost_code]`. These reports are in beta for eligible Claude Enterprise organizations.